**Q: Can I just point Claude at my everyday laptop and let it click through some expense forms for me?**

The feature for that kind of work is computer use, the Claude API capability in which Claude studies screenshots of a desktop and asks for mouse and keyboard actions. Your everyday laptop is the wrong place to run it, though. Computer use requires a sandboxed computing environment, such as a dedicated virtual machine or a container with minimal privileges.

It is also a client-side tool, so Claude never operates the machine directly. Your application takes the screenshots and carries out each click or keystroke that Claude requests. Set up the sandboxed desktop first, open the forms inside it, and connect your application to that environment.